Small features ship quickly at a startup, yet its operations lead keeps seeing the risky changes queue up behind a few people. She asks whether other fast teams have hit the same wall. Base44, a vibe-coding platform, did. Anthropic's July 2026 customer story says that before Claude Fable 5, changes to Base44's core that touched multiple interdependent parts had to wait for its top three engineers or a specialist to free up. It names two bottlenecks. One was the native mobile infrastructure, which only engineers with mobile expertise could change. The other was Base44's system prompt, which has hundreds of permutations. They vary by whether someone is on their first app or their fifth, whether they are a free user or a subscriber, and the category and features of the app being built.